**Tines' usability gain in data transformations**

Tines, a workflow automation platform, credits Claude with helping improve its complex data transformations. Product lead Stephen O'Brien called it "a profound usability gain of our product, around 10–100x improvement." He said that security analysts previously needed to consult or collaborate with a security engineer to solve a complex data transformation. Anthropic's case study states that analysts now complete instantly what once required those engineers.